Manual mode is the part of the `/pdf-viewer:annotate` command, in Anthropic's PDF Viewer plugin, that applies when the user gives explicit instructions. Examples are "highlight paragraph 3" and "stamp CONFIDENTIAL on every page". In that case Claude is told to skip the proposal step, in which it would otherwise describe the planned annotations, and to execute directly. The requirement to confirm the result with a screenshot remains.